Kenji has been drafting his own paragraphs on how Claude should use tools and what it should be careful about, trying to imitate the way the Claude Code command line behaves. His coding assistant is built on the Claude Agent SDK, and the imitation is unnecessary.

The SDK offers the `claude_code` preset, which is the actual system prompt that the Claude Code CLI uses. It carries tool usage instructions along with security and safety instructions. In TypeScript he selects it like this:

```typescript
import { query } from "@anthropic-ai/claude-agent-sdk";

for await (const message of query({
  prompt: "Add a new React component for user profiles",
  options: {
    systemPrompt: { type: "preset", preset: "claude_code" }
  }
})) {
  console.log(message);
}
```

A Python project sets `system_prompt={"type": "preset", "preset": "claude_code"}` instead. The preset has to be named, since an unset option gives only a minimal tool-calling prompt.